**Renamed my MCP server entry; what else has to change?**

I changed `Name` from "my-server" to "tickets" in `MCPServers` in our Go code. A reviewer says there's a second place. Where?

**Answer:** The toolset. The beta MCP connector in the Anthropic Go SDK has two halves that travel in the same request: the `MCPServers` entry, and a `BetaMCPToolsetParam` in `Tools` whose `MCPServerName` names that same server. Both are required, so update them together.

```go
MCPServers: []anthropic.BetaRequestMCPServerURLDefinitionParam{
    {URL: "https://mcp.example.com/mcp", Name: "tickets"},
},
Tools: []anthropic.BetaToolUnionParam{
    {OfMCPToolset: &anthropic.BetaMCPToolsetParam{MCPServerName: "tickets"}},
},
```

These fields belong to `anthropic.BetaMessageNewParams`, sent through `client.Beta.Messages.New` with `anthropic.AnthropicBetaMCPClient2025_11_20` in `Betas`.